# Briefing: returning to Building blocks after the workshop

**What it is.** Building blocks, in Anthropic's `cwc-workshops` GitHub repository, is a set of six single-file Python programs from the Code with Claude workshops, one for each Claude developer platform feature it covers. The materials are not maintained and do not accept contributions.

**The key must be in the current shell.** The programs expect `ANTHROPIC_API_KEY` to be exported. An `authentication_error` from any step means the key was not exported in the shell where that step ran, and `export ANTHROPIC_API_KEY=<your workshop key>` in that shell is the remedy.

**The SDK may need updating.** The setup script `check.py` should print three `ok` lines. When it reports instead that the Anthropic SDK is too old, the fix is `pip install -U anthropic`.

**Memories do not carry over between runs.** The sixth program, `06_memory.py`, shows the memory tool, through which Claude asks to view and create files that the user's code stores, together with context editing, which drops old tool results server-side in long conversations. Each time it runs, it deletes `./sutro_memories/` and builds it again. The README states that this reset is intentional.

**What to study next.** The README closes with seven further topics and notes that everything it covers sits on the same API. They are the Claude Agent SDK, Message Batches, prompt caching, the MCP connector, Agent Skills in the API, structured outputs, and search results delivered as content blocks with citations back. By the README's estimate, each is worth twenty minutes, and it names the tool use docs as the place to begin.